Two sisters who run a bookkeeping practice each pay for their own Claude Max plan. After the Fable 5.2 launch on November 9, 2026, one sees three usage top-ups in her account, while the other sees one and suspects a mistake.

These are Fable limit resets, which give back usage spent on Fable models. In the Claude Fable 5.2 launch offer, the number depends on how long someone has been a paid subscriber: one reset for less than six months, two for six to 12 months, and three for more than 12 months. The older sister's first paid bill was 18 months before launch, and the younger's was four months before.

The same tiers apply to Max plans, Ultra plans, premium seats on Team plans, and premium seats on legacy seat-based Enterprise plans. HIPAA-ready Enterprise plans don't get Fable limit resets.